**`access_mode` and `previous_access_mode` in Claude Tag Bundle events**

`access_mode` and `previous_access_mode` are fields of an item in `github_access_changes`, part of the Activity Feed event `ccr_agent_proxy_profile_updated` for a Claude Tag Bundle. Read them when a change adds or removes an `owner/*` repository entry. In that case the item lists no repositories that gained or lost write access. The value `all` in either field stands for `owner/*`. The Claude Tag API is in beta and open to Claude Enterprise organizations only.